To decide whether Claude Code keeps your main conversation in the prompt cache for five minutes or for a full hour, set `promptCacheTtl` to `"5m"` or `"1h"`. The choice reaches interactive sessions, `-p` runs, Agent SDK turns, and the helpers that run inline with those turns. You can put it in `~/.claude/settings.json`, `.claude/settings.json`, `.claude/settings.local.json`, or the managed settings your organization deploys. Claude Code v2.1.242 is the earliest version that supports it.

```json
{
  "promptCacheTtl": "5m"
}
```